# How to choose the core settings for a Claude Code self-hosted runner

The self-hosted runner is the process that executes Claude Code cloud sessions on your own Linux or macOS host. These steps cover its secret, directory and capacity.

1. **Have the feature enabled.** Self-hosted environments are a public beta for Team and Enterprise plans. Ask an Owner to open the **Cloud environments** admin page (claude.ai/admin-settings/cloud-environments) and turn on **Allow self-hosted environments**.

2. **Supply the secret, which is required.** `--environment-secret-file <path>` names a file that contains the environment secret. For runners spawned by the orchestrator, the optional process that starts runners as sessions queue, the file holds the single-use work-order JWT instead. The variable `SELF_HOSTED_RUNNER_ENVIRONMENT_SECRET` takes the secret value itself, not a path. The older `--pool-secret-file` and `SELF_HOSTED_RUNNER_POOL_SECRET` still work with a deprecation notice on stderr, and they are the only names that preview-program builds older than 2.1.216 recognize.

3. **Pick a base directory.** `--base-dir <path>` (`SELF_HOSTED_RUNNER_BASE_DIR`) holds repository checkouts and per-session working directories, and defaults to `/workspace`. Give the runner write access to the path or its parent. The runner creates the directory at startup and exits with `cannot create or write to base directory` when that fails. Before v2.1.225, creation waited for the first session, so a bad path failed sessions instead. Windows is unsupported and has no default, so the runner exits at startup there unless you set one.

4. **Set capacity.** `--capacity <n>` caps concurrent sessions, all belonging to the same locked owner. It defaults to `1` and has no environment variable.

5. **Repeat the same base directory and capacity on every runner** in the environment.

```bash
claude self-hosted-runner \
  --environment-secret-file /etc/runner/secret \
  --base-dir /workspace \
  --capacity 1
```